**Multiagent session in Claude Managed Agents, and one subagent is heading the wrong way. Any way to see and stop it?**

Look at session threads. In a multiagent session, where the session's agent hands work to other agents, a session thread is the thread in which each agent works. Claude Managed Agents lets you do four things with threads: list them, stream them, interrupt them and archive them.

For your case, list the session's threads to find the one in which the subagent is working. Stream that thread to follow what the agent is doing, and interrupt it if the work is off course. You can also archive the thread.